# Four mistaken assumptions about running Claude Managed Agents sessions

Developers new to Claude Managed Agents, where Anthropic hosts the agent loop and each run is a session, can carry in expectations that the platform does not share. Each correction below is independent of SDK language.

**"I can send the task and subscribe to events afterwards."**
The order is the reverse. The event stream should already be open when the kickoff goes out. The kickoff is the event that starts the work: `user.define_outcome` with a rubric, or `user.message`.

**"An unanswered permission prompt will eventually clear."**
It will not. When a tool-use event has `evaluated_permission` equal to `ask`, the call is paused and waits indefinitely for a `user.tool_confirmation`. Sending a fresh message is no way around it either, since without async tools a paused call blocks new messages to the session.

**"My loop exited on `budget_reached`, so the session is dead."**
Exiting was correct, because a client breaks on `session.status_idle` for every `stop_reason` except `requires_action`. The conclusion is wrong. `budget_reached` is not terminal, and the session resumes if its budget is changed or removed. No other action resumes it.

**"I have to work out for myself where the agent saved its deliverables."**
There is a fixed location. A session's artifacts land in `/mnt/session/outputs/`, and the client finds them by listing files scoped to the session:

```
files.list({scope_id: session.id, ...})
```

Here `scope_id` takes the session's ID, and `...` marks any further arguments.